A pull request should not be able to rewrite the check that judges it. The triggers `pull_request_target` and `issue_comment` prevent this by loading the workflow from the base/default branch, whereas `pull_request_review` runs from the merge ref. The guarantee has a limit: an actor able to push workflow changes to the default branch can spoof any required status check, which is why `.github/workflows/` needs branch protection or CODEOWNERS. This reasoning explains why the example workflow for Agent Approval Check in anthropics/claude-code-action uses the first two triggers and leaves out `pull_request_review`.